An HR onboarding tool grants building access after a manager agrees. Its backend scans the session for a result reading "approved" from the custom tool that asks the manager, and then activates the badge. The developer reasons that only his application could have sent that result.

That reasoning fails in Claude Managed Agents with async tools (beta, header `managed-agents-2026-04-01`), where the agent calls tools from scripts. A custom tool's result arrives as a `user.custom_tool_result` event, and a script can send that result itself. In any environment, the script needs a call that can use a credential that the API accepts for `user.custom_tool_result`. In a self-hosted sandbox, any code that can use the worker's credential can do the same.

The result is therefore no proof of approval. The badge code should check an approval record that is filled from the manager directly, not from anything the agent sends.